Sentence and paragraph count limits are a more effective way to shorten Claude's responses than an exact word count or a word limit. The reason is that large language models (LLMs) count tokens, not words. "Explain this error in one paragraph" is therefore a better request than "Explain this error in 80 words." A prompt can also ask Claude directly to be concise, or to reduce its verbosity when output runs too long. Shorter output lowers latency on the Claude API.